The manager of a ski resort asked how the new lift-pass assistant scored, and the developer is about to forward `results.jsonl`, or perhaps write a quick HTML page around it.

Neither fits the claude-api skill's eval workflow. Results are delivered as the built `report.html`, never as raw JSON or hand-rolled HTML. One of the skill's builders produces it, run with `node` or `bun`, and the full builder is preferred when it exists in the skill's directory:

```bash
R="<base directory>/shared/evals/report"
B="$R/build-report.mjs"; [ -f "$B" ] || B="$R/build-report-lite.mjs"
node "$B" .claude/hillclimb/<flow>/
```

There is one exception. On a machine with neither `node` nor `bun`, the deliverable becomes a markdown table computed from `results.jsonl`, together with the trace file paths. Hand-rolled HTML stays ruled out in that case too.